`invalid_request_error` with status 409 is the Compliance API's answer (Claude Enterprise only) when Delete project targets a classic project, the kind that bundles chats, while chats are attached:

```json
{
  "error": {
    "type": "invalid_request_error",
    "message": "The \"claude_proj_01KGp4eZNug9ri4kE35RSppq\" project cannot be deleted as it has chats attached to it. Delete or detach all chats, and try deleting the project again."
  }
}
```

Every attached chat has to be handled first, either by permanent deletion with `DELETE /v1/compliance/apps/chats/{claude_chat_id}` or by moving it out of the project from claude.ai. The project delete can then be retried.